Before approving a feature that serves agent playbooks from the company's Model Context Protocol (MCP) server, a platform architect named Ingrid asks what else the team must adopt first, and whether the protocol version changes anything.

The feature is the MCP Skills Extension (SEP-2640, created 2026-04-23), which serves skills, meaning directories of workflow instructions for agents. Its only dependency is the base MCP Resources primitive, so no other extension is a prerequisite. One detail depends on the version. In protocol versions 2026-07-28 and later, results from `skills/list`, the method that enumerates a server's skills, also carry the list-caching attributes of the base protocol, defined in SEP-2549. Ingrid's team needs Resources support, and where it speaks version 2026-07-28 or newer, its `skills/list` results include those caching attributes as well.